# How to Assemble the Reply for a Morning Plant Pulse Run

These steps follow what the `morning-plant-pulse` skill, the overnight production-report chain in Anthropic's Claude for Manufacturing plugin, tells Claude to put in its reply.

1. **Write a short summary.** Aim for about 150 words and stay within 200. The full page belongs on the site's Operations Command Center dashboard or in a file.
2. **Add one line per day record.** A day record holds one production day's results. Give its key, its `data_complete` value, the gap if there is one, and whether it was stored.
3. **Save the page if the publish returned no URL.** Use this path and name it in the reply:

```
pulse-output/operations-<site>-<YYYY-MM-DD>.html
```

4. **Recognise the two cases that put more in the reply.** With no publish and no way to write a file, print the full page. When a request picks or skips sections, it is not the whole report, so those sections go in the reply in full.
5. **Keep raw records out.** A record handed to another skill is saved and summarised, never pasted as raw YAML. Memory blocks are written where the plant's memory lives. The name on an approval is asked for and never taken from the account.
6. **Point to the short Operations page.** This page, separate from the dashboard, is a file and is never pasted in. Name its path and list its decisions, one line each, above the last line. If code execution is unavailable there is no short page, and a single line says so.
7. **End on the dashboard's status.** After a successful publish, the last line is the dashboard line with its URL. If publishing fails or the tools are absent, fall back to the page in the conversation, the placement line "save it over yesterday's", and "The dashboard was not updated: [reason]." The run never stalls on a failed publish.